While reviewing a colleague's pull request, Lucía spots two Zoom permission strings that differ by a single letter and suspects a typo. One feature operates a meeting room's controls, and the other updates emergency-related signage.

Both spellings are listed in `granular-scopes.md`, the reference in the partner-built Zoom plugin (Anthropic's knowledge-work-plugins repository) that maps Zoom API endpoints to granular OAuth scopes. They belong to different endpoints:

| Endpoint | Scopes |
|---|---|
| Use Zoom Room controls | `zoom_rooms:update:room_control:admin`, `zoom_rooms:update:room_control:master` |
| Update E911 digital signage | `zoom_rooms:update:room_controls:admin`, `zoom_rooms:update:room_controls:master` |

The singular `room_control` goes with Use Zoom Room controls, and the plural `room_controls` goes with Update E911 digital signage. The names can mislead, because the endpoint with the plural word "controls" in its title takes the singular scope. Lucía checks each feature against its row and leaves both strings in place.